Before a planning meeting, a tech lead needs two views of the same system map: the big picture for the opening minutes, then a closer look at one area. Hiding items one at a time would be slow. The concept-map template of the playground skill, part of the Playground plugin in Anthropic's repository anthropics/claude-plugins-official, has Claude add presets when the playground, a self-contained interactive HTML file, maps a codebase or domain. Nodes are the concepts on the map, and there are two presets that act on them. "Zoom out" hides internal nodes and shows only the top-level ones. "Focus on [layer]" highlights the nodes in one area, with the layer's name filling the brackets. He can open with "Zoom out" and then switch to the focus preset.